A 0.1 point change in an NPS survey score is noise, not signal, and reading meaning into it is over-interpreting a small difference. Four related errors are giving averages with no distribution, overlooking that non-respondents may differ systematically from respondents, mistaking correlation for causation in cross-tabulations, and treating Likert scales as interval data, that is, assuming the step from "Strongly Agree" to "Agree" equals the step from "Agree" to "Neutral". The five together are the common survey analysis mistakes named in the synthesize-research skill of Anthropic's product-management plugin, on GitHub at anthropics/knowledge-work-plugins.